# How to install Claude in Chrome and begin a first task

Claude in Chrome is an extension for paid Claude plans that lets Claude read and operate websites. It needs Google Chrome itself: other Chromium-based browsers are unsupported, and so are mobile devices.

**Installation**

1. Open a Google Chrome window and find Claude in Chrome in the Chrome Web Store.
2. Click "Add to Chrome."
3. Sign in with your Claude account when prompted.
4. Click the puzzle piece icon, then the thumbtack beside "Claude," to pin the extension.
5. Grant the permissions that the extension requires.

**What step 5 allows**

Six of the required permissions concern how Claude handles the browser. With `scripting`, Claude reads the text of webpages. The `debugger` permission gives Claude actual control when you ask for a task, so it can click buttons, type and take screenshots. Accurate clicking depends on knowing your screen size, which `system.display` provides. Claude opens, closes and switches tabs through `tabs`, and `tabGroups` collects the tabs it opens into a differently colored group so you can tell them from your own. Finally, `webNavigation` lets Claude step in when it detects that you are on a high-risk website.

**The first task**

Click the Claude icon in the toolbar to open the side panel. It begins in "Automatically approve" mode. In that mode Claude keeps working without stopping, checks every action for safety, and pauses to ask you when something needs your approval. You can pick another mode, and the side panel remembers that selection in later sessions. Before handing over a task, read "Use Claude in Chrome safely," because the extension is still risky.